**Q: What does srt-proxy do if the decider process is still alive but has stopped reading what the proxy sends it?**

There is a ceiling on the backlog. The decider is the separate process that `srt-proxy`, the standalone proxy mode of Anthropic's Sandbox Runtime, consults before forwarding any request, and the proxy writes messages called frames to it. When the frames written to the decider and not yet read by it exceed about 117 MiB, the proxy counts the decider as dead. A dead decider means that pending requests get 503 and the proxy exits, since `srt-proxy` never forwards a request with no decider.